The Claude API is one of the ways Anthropic offers Claude to government. For that use it is available on two clouds, AWS GovCloud and Google Cloud, with authorizations that go up to FedRAMP High. On AWS GovCloud the route is Amazon Bedrock, and on Google Cloud it is Vertex with Assured Workloads.